**The Servers screen of the MCP Inspector web client**

Servers is the entry screen of the MCP Inspector web client. Each row gives a server's transport, its connection state and a control that opens the per-server settings. Two launch forms make the list editable:

```bash
mcp-inspector --web
npx @modelcontextprotocol/inspector --catalog ./mcp.json
```

The first reads the default catalog (the file that holds the server list), `~/.mcp-inspector/mcp.json`, which is seeded on first launch. The second, `--catalog <path>`, uses the named file and seeds it with the sample servers if it is missing.